A front-end developer's Claude Code slash command has options that nobody on his team uses, because the only explanation lives in a separate wiki page they never open. He wants the usage notes to travel with the command.

The "embedded examples" pattern in the documentation-patterns reference of the plugin-dev plugin's command-development skill, in Anthropic's claude-plugins-official repository, puts usage documentation inside the command file, ahead of the implementation. It has three parts. Basic Usage shows the plain call, `/feature analyze src/`. Advanced Usage shows an option, `/feature analyze src/ --detailed`, and lists what it adds: feature breakdown by file, usage patterns and optimization suggestions. Numbered Use Cases each pair an invocation with a one-line explanation; Use Case 3, for instance, pairs `/feature analyze src/ --compare baseline.json` with "Compare current features against baseline."

After a divider, the template says "Now processing your request..." and the implementation follows.